**What does the "Verified" label on Graph Maker's marketplace page mean?**

It is the plugin's developer tier. Graph Maker, made by Pagespool, is shown in the Claude marketplace on claude.com with the developer tier Verified. The marketplace explains the tier in one sentence: "Verified plugins come from developers whose identity Anthropic has verified." The label is therefore a statement about who the developer is. For Graph Maker, it tells you that Anthropic has verified the identity of Pagespool, the developer behind this plugin for turning numbers into graphs.